Renewals at a project-management software firm are dipping, and Leila, who leads customer success there, needs an explanation before a leadership meeting soon. She doesn't want to wait three months for an answer, and she wonders whether a research tool would suit a team like hers.

The Perspective AI listing in the Claude marketplace describes her case. It says the product is built for teams at tech and subscription companies, and it names four: customer success, product, sales and marketing. In the listing's words, these teams need to know why customers subscribe, stay or cancel, "and want the answer in days rather than a quarter." Perspective AI gathers those answers through AI-moderated interviews, and its connector lets Claude design a study, launch it, and analyze the conversations while it runs.